The browser use tool on Claude Platform lets Claude navigate webpages, read them, and interact with them in a browser environment that you provide. It suits tasks that stay inside the browser from start to finish. For that kind of work it is a closer fit than the computer use tool, which gives Claude screenshot, mouse, and keyboard control of a desktop environment.